During code review at a grocery delivery company, someone flags a new substitution-suggestion service: it calls Claude Opus 4.7 with no setting that asks for the company's reserved fast lane. The reviewer wants an opt-in flag added. None is required. The reserved lane is Priority Tier, and when an organization holds a Priority Tier commitment, its Messages API requests on the Claude API use that tier by default. The `service_tier` parameter defaults to `"auto"`, which takes Priority Tier capacity if available and falls back otherwise. Reading `usage.service_tier` in the response confirms the outcome; `"priority"` means Priority Tier was assigned. Two conditions apply. The commitment is a prerequisite, and it is tied to a specific model version, so it must cover the one being called. Anthropic no longer sells these commitments, and service tiers are legacy; current holders keep access through their contract end date.